`undo_edit` was one of the commands in the first release of Claude's text editor tool, `text_editor_20241022`, dated October 22, 2024. The tool lets Claude view, create and edit text files. Version `text_editor_20250429`, released on April 29, 2025 for Claude 4, removed `undo_edit`. The later `text_editor_20250728`, released on July 28, 2025, did not restore it: apart from fixes and the optional `max_characters` parameter, that version was identical to the April one.